**Brand discovery in the Brand Voice plugin**

Brand Voice is a plugin that Tribe AI built for Claude Cowork, and its files are published in the anthropics/knowledge-work-plugins repository on GitHub. One of its slash commands, `/brand-voice:discover-brand`, searches the enterprise platforms that a user has connected for brand materials and gathers the findings into a discovery report.

The search reaches nine platforms: Notion, Confluence, Google Drive, Box, SharePoint, Figma, Gong, Granola and Slack. On them the command looks for brand guidelines, style guides, messaging frameworks, templates and conversation transcripts.

An optional argument shapes the search. The command's header gives this hint for it:

```
description: Search connected platforms for brand materials and produce a discovery report
argument-hint: "[company name or platforms to search]"
```

The two kinds of argument do different jobs. A company name is used to run targeted searches. A list of platforms acts as a limit, so the search covers those platforms and no others.

The discovery report is a structured summary with four parts: the sources that the search turned up, the brand elements, the conflicts, and the open questions. After presenting it, Claude is told to offer four ways forward. The user can have brand guidelines generated, work through the open questions, save the report, or expand the search.